**Why an MCP widget renders blank with a CDN import**

A blank widget is what results when the script in an MCP app's iframe loads its `App` class from a CDN, as in `import { App } from "https://esm.sh/..."`. The fetches for transitive dependencies are stopped by the iframe's CSP, its content security policy. The `build-mcp-app` skill in the `mcp-server-dev` plugin says not to do this and has the server inline the library at startup. The contents of `@modelcontextprotocol/ext-apps/app-with-deps` are written into the widget HTML where the `/*__EXT_APPS_BUNDLE__*/` placeholder stands, so the script needs only this line:

```js
const { App } = globalThis.ExtApps;
```